**Choosing where to deploy Claude Code: a decision guide**

An organization can deploy Claude Code, Anthropic's coding agent, in four ways: through Anthropic Cloud (SaaS), Amazon Bedrock, Gemini Enterprise Agent Platform or Microsoft Foundry. The questions below help narrow the choice.

**Should it use your existing IAM setup?** Deployments through Amazon Bedrock, Gemini Enterprise Agent Platform and Microsoft Foundry integrate with existing IAM (identity and access management) configurations. On AWS, CloudTrail logging is part of the integration as well.

**Do you want network isolation?** VPC isolation and private endpoints may be available through the cloud provider, so confirm availability with that provider.

**Where will sessions run?** A local session runs on the user's machine and calls the model API directly. A cloud session runs in an isolated virtual machine.

**How will you watch usage?** OpenTelemetry export sends session, token and cost metrics to your observability stack. Organizations on the Claude Enterprise plan also get the Compliance API, which pulls activity and audit logs into a SIEM (security information and event management system). Security teams can use it to retrieve Claude Code session records from the CLI and desktop app for audits and eDiscovery.

**What assurances does Anthropic give?** It cites SOC 2 Type II, ISO 27001 and ISO 42001 certification, and states that Claude Code for Enterprise is encrypted in transit and at rest.

**Does it suit your workloads?** Fit with existing work was a factor for Citi. According to a customer quote on Anthropic's Claude Code for Enterprise page, Citi chose Claude as part of its AI-powered Developer Platform for three reasons: compatibility with Citi's workloads, advanced planning and agentic coding capabilities, and a focus on safety and reliability.